**What JSON goes in the body when creating a Zoom meeting by API? An example would help.**

The create-meeting example in `build-zoom-rest-api-app`, the Zoom REST API skill of the Zoom plugin in Anthropic's knowledge-work-plugins repository, posts a body with `topic`, `type`, `start_time`, `duration` and a nested `settings` object. The `start_time` value is a timestamp in the form `2025-03-15T10:00:00Z`, and `settings` contains `join_before_host` and `waiting_room`.

```json
{
  "topic": "Team Standup",
  "type": 2,
  "start_time": "2025-03-15T10:00:00Z",
  "duration": 30,
  "settings": {
    "join_before_host": false,
    "waiting_room": true
  }
}
```